A startup founder with a single GPU finds that refolding several hundred binder candidates with every available predictor would use up most of his compute time. The binder-gauntlet step catalogue in Anthropic's `anthropics/life-sciences` repository expects this. Step 3, complex re-prediction, folds each candidate together with the target and typically costs of the order of 10–60 seconds per complex per seed, so it dominates the run time. The catalogue's advice is to screen cheaply first, with one fast predictor, one seed and the whole batch. Extra seeds and the slower predictors are then spent only on the candidates that survive. Hardware also depends on the choice of tool: the alignment-based and diffusion-based predictors are the ones that need the larger cards and more host memory, which he checks against his own machine.